Every morning a DevOps contractor opens a laptop, runs a health check for a client's warehouse system, and starts a Claude session if the numbers look off. When he takes a day off, nothing gets checked.

The trigger layer of the monitoring loop in Claude Academy's AI-native SDLC playbook replaces that ritual. It can be a scheduled workflow in GitHub or GitLab, a webhook from the existing monitoring stack, or a cron job inside the network. Claude then runs stateless in one of two forms: as a non-interactive Claude Code step on a CI runner, or as an Agent SDK service in a sandboxed container. Because the run is stateless and non-interactive, a loop can begin and end without anyone starting it. For this client, an hourly scheduled workflow could run the detection script and start Claude when a metric breaches its normal range.